# Connecting to an MCP server from C#

An MCP (Model Context Protocol) client reaches a server through a transport, the channel that carries their communication. The C# quickstart client uses stdio, and it starts the server itself with a command that it works out from its own command line.

```csharp
var (command, arguments) = GetCommandAndArguments(args);

var clientTransport = new StdioClientTransport(new()
{
    Name = "Demo Server",
    Command = command,
    Arguments = arguments,
});

await using var mcpClient = await McpClient.CreateAsync(clientTransport);

var tools = await mcpClient.ListToolsAsync();
foreach (var tool in tools)
{
    Console.WriteLine($"Connected to server with tools: {tool.Name}");
}
```

`StdioClientTransport` holds a name, a command and its arguments, and `McpClient.CreateAsync()` initializes the client from it. `ListToolsAsync()` then returns the tools that the connected server makes available, and the loop prints each `tool.Name`.

The helper placed at the end of `Program.cs` picks the command, which is how one client supports Python, Node.js and .NET servers:

```csharp
static (string command, string[] arguments) GetCommandAndArguments(string[] args)
{
    return args switch
    {
        [var script] when script.EndsWith(".py") => ("python", args),
        [var script] when script.EndsWith(".js") => ("node", args),
        [var script] when Directory.Exists(script) || (File.Exists(script) && script.EndsWith(".csproj")) => ("dotnet", ["run", "--project", script, "--no-build"]),
        _ => throw new NotSupportedException("An unsupported server script was provided. Supported scripts are .py, .js, or .csproj")
    };
}
```

Every accepted pattern has exactly one argument. A `.py` file goes to `python`, a `.js` file goes to `node`, and an existing directory or existing `.csproj` file goes to `dotnet run --project <script> --no-build`. Everything else raises `NotSupportedException`.

Connecting and listing tools are the first two of four stages in a run. The client next opens an interactive chat in which the user enters queries and Claude responds, and it finally exits the session when the user is done.